An 81% reading and a 90% reading appeared for the same moment in one Claude Code test session on Claude Haiku 4.5. The 90% came from Claude Code's own notice, which measures toward the auto-compact point; the 81% came from a band measuring against the whole context window. That band had climbed from ☀ 18% through ☂ 67% to ☇ 81% across three turns that each read more of a test repo's five 42 KB source files. It was drawn by the Token Weather mod from anthropics/claude-code-playground.